**Empty context string or SHA-256 digest: settings for checkpoint verification**

Setting up a cryptography library for checkpoints of the Access Transparency transparency log (a Compliance API beta) calls for different inputs per key type. An empty context string and the note body, which is the checkpoint's signed text, go to an ML-DSA-65 (FIPS 204) verifier when the key's `algorithm` is `ml_dsa_65`. The SHA-256 of that body and an ASN.1 DER signature go to an ECDSA P-256 verifier when it is `ecdsa_p256_sha256`. Keys in `log_keys` with an unsupported algorithm are skipped.